**Token count came back smaller after I edited an early message. Where did the tokens go?**

If the model has preserved thinking (Claude Fable 5.2, for example) and `thinking.block_binding.prefix_mismatch_behavior` is "drop_block", the missing tokens may be dropped reasoning. Each thinking block is bound to the conversation that came before it, so an edit to an early turn invalidates the blocks after it.

The Claude API's `/v1/messages/count_tokens` endpoint applies that check to replayed blocks. In `drop_block` mode it returns 200 and leaves any block that fails out of the count. The response has no `input_transformations` array listing the drops, so the success status does not prove your history is intact. Counting the same request in `error` mode returns a 400 when a block mismatches.